Wedding season is finished, and an event caterer's Python back office should drop the banquet crew's special rule on a menu-costing extension for Claude, then store a receipt for the action.

The rule is a group installation setting on an organization-owned plugin, and the Plugins API for Claude Enterprise removes it with an Enterprise Admin API key holding `write:plugins`. In the Python SDK, the group ID comes first and the plugin ID is a keyword argument:

```python
client = anthropic.Anthropic()

removed_setting = client.organization.plugins.installation_settings.remove(
    "rbac_group_01F3xQqQzXyWvUtSrQpOnMlK",
    plugin_id="plugin_01Hq3vX8kZcN2mB7pR4tY9wL",
)
```

The response has no `id`, so the receipt should be keyed by `plugin_id` and `target` together:

```json
{
  "type": "plugin_installation_setting_deleted",
  "plugin_id": "plugin_01Hq3vX8kZcN2mB7pR4tY9wL",
  "target": { "type": "rbac_group", "rbac_group_id": "rbac_group_01F3xQqQzXyWvUtSrQpOnMlK" }
}
```

When the organization-wide setting is the one removed, `target` is `{"type": "organization"}`.